**Migration plan: moving a continuing customer from an old workspace and user profile to new ones**

Situation: an end customer on Claude Platform asked for erasure but remains a customer. Their user profile (the `uprof_` record that identifies them on requests) is attached to a workspace.

Two platform rules shape the plan. The user profile attached to a workspace can't be changed, so the old workspace can't be pointed at a new profile. Files and other data don't move between workspaces, so anything worth keeping must be taken out of the old one.

| Phase | Work | Note |
| --- | --- | --- |
| 0 | If you offer this customer zero data retention (ZDR), read Anthropic's rules under "If you replace a user profile". | Do this before anything else. |
| 1 | Create a new user profile. | The old one stays for now. |
| 2 | Set up a new workspace for the new user profile and move the customer's requests to that workspace and the new ID. | This precedes any archiving. |
| 3 | List your workspaces with the Admin API, which needs admin access, and match the old ID against `user_profile_id`. | Read every page. On Claude Platform on AWS, repeat for each AWS account and region you use. |
| 4 | Take out what you still need from each match, and delete whatever has to be erased. | This is the last chance to do either. |
| 5 | Archive each matching workspace. | Archiving can't be undone and stops all requests through the workspace. |
| 6 | Delete the old user profile. | The delete can't be undone either. |

Phase 4 matters because archiving leaves a workspace's files and message batch results in place. Once the workspace is archived, you can neither download nor delete them.